**Claude Tag inheritance works per setting**

Inheritance in the Claude Tag API (beta, Claude Enterprise only) is resolved for each setting on its own. Storing one value on a Slack channel doesn't stop the channel from inheriting the others. For example, a channel can turn Claude on with `enabled` in a workspace that turns it off, and still inherit that workspace's `model`.